Microsoft Foundry (hosted on Anthropic) and Claude Models on Google Cloud (Google managed) have matching availability for mid-conversation system messages, which are `role: "system"` entries appended to `messages`. Each lists the Messages API alone, with no Managed Agents entry. Their common 13 models are Claude Fable 5.2, Claude Mythos 5.2, Claude Fable 5.1, Claude Mythos 5.1, Claude Fable 5, Claude Mythos 5, Claude Opus 5.6, Claude Opus 5.5, Claude Opus 5, Claude Opus 4.8, Claude Sonnet 5.6, Claude Sonnet 5.5 and Claude Haiku 5.5.